Deciding between create and continue, attaching the `message-threads-2026-08-12` header, and resending the history after `thread_not_found` are chores you can hand off when using message threads (beta) on the Claude Messages API. One job remains yours: persistence. The component that does the rest holds the full conversation only in memory while its object exists, so save the messages separately if they are needed after the process ends. That component is the SDK thread helper.